An analyst at a nonprofit loses the first week of every month to assembling the same figures for leadership, and she asks whether that chore can shrink. Montgomery County Food Bank in Texas reported a sharp reduction in this kind of work. A monthly reporting spreadsheet took Stephanie Arend, its Data Analytics Manager, a week to put together. With Claude Fable and Claude in Excel, the food bank said, the job fell to 30 seconds. The Claude customer case study names Claude Fable 5.1 as the model that took on the food bank's hardest strategy and data problems. The change from a week to 30 seconds is the food bank's own reported result, and it applies to that one monthly spreadsheet.